**Reading, inspecting and removing a project document through the Claude Compliance API**

Three things can be done to an individual project document through the Claude Compliance API: read its text, look up its metadata, or delete it. Each action has its own endpoint, named "Get project document content", "Get project document metadata" and "Delete project document". All three are built on the same base path:

```
/v1/compliance/apps/projects/documents/{document_id}
```

A `GET` to that path reads the content, a `GET` with `/metadata` appended reads only the metadata, and a `DELETE` to the path removes the document.